You don't have to guess which permission an Admin API key is missing when a Claude Desktop configuration request is denied. The response body shows both the scopes currently on the key and the single scope required, so comparing them reveals the gap. This detail comes with status `403` from `https://api.anthropic.com/v1/organizations/desktop_config` when a missing scope is the cause. With curl 7.76 or later, `--fail-with-body` keeps that message, while `--fail` discards it.